Testing a birdwatching assistant built on `claude-opus-5-6`, a developer asks about a regional species checklist without giving a link. The reply mentions a plausible address for it, and the developer wonders why that page cannot then be read.

This is a deliberate rule of Claude Platform's web fetch tool, the feature that retrieves webpages and PDFs. To limit data exfiltration, Claude cannot fetch URLs that appear only in its own output. A URL is fetchable only if it previously appeared in the conversation in one of these places:

- a user message
- a client-side tool result, returned by a tool that your application runs
- an earlier web search or web fetch result

The fix is to have the user or app supply the link in a user message, or to enable the web search tool too, so Claude can locate the checklist first. These restrictions reduce exfiltration risk but leave residual risk.